**Q: Does the `display` option under `thinking` affect my code's logic, or is it purely cosmetic? I'm measuring how long Claude goes without reporting.**

**A:** It determines whether that measurement is right. On the Claude API, a loop that counts silent agent steps should request progress updates, shown here as a Python SDK argument:

```python
thinking={"type": "adaptive", "display": "updates"}
```

Under `"updates"`, any `thinking` block that contains text is a progress update, so your code can show it and treat the step as not silent. Under `"omitted"`, all `thinking` blocks are empty, so the count of silent steps would be wrong. Progress updates are a beta feature that needs `thinking-display-updates-2026-08-18`, and they work on supported models such as `claude-opus-5-6`.